**Q: My mod approved a tool call, yet Claude told me the call was denied because the rules "could not be checked." Who denied it?**

Claude Code's built-in guard did. The full text is:

```
the rules and hooks in your settings could not be checked for this call, so it is refused
```

The guard is the part of Claude Code that can refuse a mod, or one of a mod's answers or calls. In this case it was checking a call that a mod had approved, and the check itself failed. Because it couldn't finish checking, it refused the call. The text is delivered as the reason Claude reads for the denied call, which explains why you heard about it through Claude's reply.